# MCP TypeScript SDK v1 and v2 compared

The TypeScript SDK for the Model Context Protocol (MCP) changed its package name between versions: v1 is `@modelcontextprotocol/sdk`, and a v2 server uses `@modelcontextprotocol/server`. The v2 guide in Anthropic's mcp-builder skill warns that most published examples and training data show v1 code, and that such code has to be translated before use.

| Topic | v1 | v2 |
|---|---|---|
| Server import | `@modelcontextprotocol/sdk/server/mcp.js` | `@modelcontextprotocol/server` |
| stdio import | `@modelcontextprotocol/sdk/server/stdio.js` | `@modelcontextprotocol/server/stdio` |
| Zod | `zod ^3`, `import { z } from "zod"` | `zod ^4.2.0`, `import * as z from "zod/v4"` |
| Input schema | `inputSchema: { q: z.string() }` | `inputSchema: z.object({ q: z.string() })` |
| Registration | `server.tool(...)`, `server.resource(...)`, `server.prompt(...)` | `registerTool`, `registerResource`, `registerPrompt` |
| stdio startup | `new StdioServerTransport()` + `server.connect(transport)` | `serveStdio(createServer)` |
| HTTP | Per-request `StreamableHTTPServerTransport` + `express.json()` | `createMcpHandler(createServer)` + `createMcpExpressApp()` + `toNodeHandler()` |
| Handler context | `extra.signal`, `extra.authInfo` | `ctx.mcpReq.signal`, `ctx.http?.authInfo` |
| Errors | `McpError`, `ErrorCode` | `ProtocolError`, `ProtocolErrorCode` |
| Runtime | Node.js 18+ | Node.js 20+ |

The rows differ in strictness. The three v1 registration methods were removed outright in v2. The stdio transport class, by contrast, survives: `StdioServerTransport` still works when it is imported from `@modelcontextprotocol/server/stdio`.

Two terms in the table need a definition. The v1 schema style is called a raw shape, a plain object of Zod fields with no `z.object` around it. `createServer` is the factory function that a developer writes to build and return an `McpServer`, and both v2 transport entry points receive it as an argument.

On the runtime row, the guide's template package.json is slightly more specific than "20+": it declares `"engines": { "node": ">=20.3" }` alongside `"type": "module"`.